Someone who wants Claude to search arXiv pre-prints quickly and read them in full can look in the Claude marketplace, where one listing offers that pairing of fast search and full-text access. The entry is called alphaXiv. It can be added to Claude from its marketplace page, whose address is claude.com/marketplace/plugins/alphaxiv.